Key rotation by a token issuer can leave a gateway facing a key id that its cached keys do not contain. The Claude Tag documentation offers troubleshooting advice for this, and it is put into code as one refresh of the key cache before any rejection for an unknown key id. A token whose key is still unknown after that refresh is rejected. The sample gateway `anthropics/claude-tag-wif-gateway-sample` handles rotation in this way.